# Design note: what the Claude Code VS Code extension and the Claude Code CLI have in common

A developer who uses both the chat panel in VS Code and the Claude Code CLI should know two places where they meet: the saved login and the settings file.

## One saved login

The extension and the CLI don't keep separate logins. They share a single saved one. From the extension, it is managed by typing `/` in the prompt box, the text field at the bottom of the chat panel:

- **Status** reports the account you are signed in to.
- **Switch account** brings up the sign-in screen for a different account.
- **Sign out** signs you out of your Anthropic account.

Signing out costs more than the account login. Saved MCP server logins and plugin secrets are lost with it.

## One place for provider variables

Without further configuration, Claude Code connects straight to Anthropic's API. Moving the extension to Amazon Bedrock, Google Cloud's Agent Platform, or Microsoft Foundry takes three actions: check **Disable Login Prompt** (`claudeCode.disableLoginPrompt`) in VS Code's settings so the sign-in screen is off, complete the provider's setup guide, and save the provider's environment variables.

The location for those variables is the `env` block of `~/.claude/settings.json`. It is the right place because the extension and the CLI both get what is stored there, so a variable such as `CLAUDE_CODE_USE_FOUNDRY` is written once and serves both.

A third-party provider also changes the account menu. **Sign out** doesn't appear, and **Switch account** is usually missing as well.